**What `oauth-wag+jwt` identifies**

An authorization server that receives a JWT whose `typ` header reads `oauth-wag+jwt` is looking at a type taken from the Workload Authorization Grant draft specification. Self-hosted Claude Managed Agents deployments sign such JSON Web Tokens and submit them with `resource` and `scope` parameters, using the RFC 7523 JWT bearer grant type, in exchange for access tokens. In Managed Agents, this token is the workload authorization grant.